A training coordinator at a logistics firm is revising his internal guide to Claude Enterprise. He remembers colleagues handing their Claude work to entire teams before August 2026, so he wonders what actually changed that month.

The change was in what could be shared. Claude Enterprise users could already share projects with groups. On August 13, 2026, Anthropic's Claude changelog announced that group sharing now covers skills as well, in beta. The entry reads: "You can now share a skill with a whole group on Claude Enterprise, in beta. You could already share projects with groups."

His guide should therefore list project sharing with groups as the earlier capability and skill sharing with groups as the beta addition. It should also state the condition: skill sharing works once an admin turns on group sharing for skills and allows sharing with the group in question.